# How to Prepare Third-Party Settings for Claude Desktop v4.4212.0

These steps are for administrators of third-party (3P) deployments of Claude Desktop. They cover three settings that v4.4212.0 (2026-10-29) added and one breaking change that it made.

1. **Check whether `desktopHome` is set.** The release changed an unset `desktopHome` to read as `standard` at launches after 12:00 PM PT on November 10, 2026. Unified Claude then opens with Cowork on, even where `coworkTabEnabled` is `false`. If you relied on `coworkTabEnabled` to keep Cowork off, give `desktopHome` an explicit value.

2. **Decide whether people should see projects.** Set `projectsEnabled` to `false` to hide projects in Chat and Cowork. Nothing is deleted, and the projects come back when you turn the setting on again.

3. **Consider scanning skills.** The beta setting `skillScanningEnabled` runs a security scan on each skill that a user creates or uploads, before the skill can be used. A skill that fails the scan is blocked, so tell your users why one may be unavailable.

4. **Add a status line if you want one.** `sessionStatusLine` shows one line of text above the message box in Cowork, Chat and Code. The app runs a program, and that program prints the text. Where you install the program matters:

| Platform | Requirement |
|---|---|
| macOS and Linux | The program and every folder above it must be writable only by root. |
| Windows | The program must be in Program Files on the system drive. |